**Reference files in MCP Server Dev**

The skills in the MCP Server Dev plugin for Claude, which are `build-mcp-server`, `build-mcp-app` and `build-mcpb`, include reference files for building MCP (Model Context Protocol) servers. The files cover five subjects: auth flows, widget templates, iframe sandbox constraints, manifest schemas, and security hardening guidelines. The iframe material relates to the plugin's interactive widgets, which are rendered in chat via sandboxed iframes.